**Q: I ran `resources/directory/read` in the MCP Inspector CLI and got only part of the directory. Shouldn't it return everything? Also, which resource methods need a URI?**

A partial result is expected, because `resources/directory/read` returns one page at a time. To get the following page, take the `nextCursor` value from the previous page and pass it back through the optional `--cursor` flag.

```bash
mcp-inspector --cli node build/index.js --method resources/directory/read --uri <uri>

mcp-inspector --cli node build/index.js --method resources/directory/read \
  --uri <uri> --cursor <nextCursor>
```

As for URIs, both read methods require `--uri`: `resources/read` and `resources/directory/read`. The two listing methods, `resources/list` and `resources/templates/list`, need no companion flags beyond the Model Context Protocol server you are targeting.